**Worked Example: One Permission at Three Levels of Privilege Scoping**

Anthropic's guide "Zero Trust for AI agents" separates two questions. Permission models define what agents can do, while privilege scoping determines when those permissions apply and how long they last. Static permissions granted at deployment stay active indefinitely and create persistent exposure. Dynamic scoping grants access only when needed and revokes it automatically, which limits blast radius and exposure windows.

Consider a hypothetical agent that occasionally writes to one database, and follow that write permission through the guide's three tiers.

**Foundation: static least-privilege roles per agent function.** The team defines the agent's role boundary during deployment, an approach closely aligned with role-based access control (RBAC). Write access belongs to the role because the task requires it. Permissions are reviewed and certified periodically, and if a review finds the write permission unused, it is removed.

**Enterprise: dynamic privilege adjustment based on task requirements.** The agent now sits at baseline permissions. Its privileges are elevated only when a specific task needs the write, and they return to baseline after the task completes. Every privilege change is logged. The guide likens this to an operating system prompting for an administrator password and then going back to standard permissions.

**Advanced: Just-In-Time (JIT) and Just-Enough-Administration (JEA) with automatic expiration.** The write permission is granted only at the moment of need, scoped to that specific resource for a specific duration. It is revoked automatically once the task completes or a timeout is reached, so no standing access persists beyond what is actively needed.